**Q: Two candidate models are nearly tied in our Claude API eval, and the judge comes from the same family as one of them. Should that worry me?**

Somewhat, yes. A judge from the same family as a model under test tends to prefer outputs that resemble its own. This self-preference could be enough to tip a near tie.

The firm rule is to avoid using the exact model under test as its own judge. A same-family judge isn't ruled out, but close calls like yours are where alternatives are worth considering: a judge from a different model family, or a small jury of several judges, so that one model's taste doesn't decide the outcome.